An IT engineer at a university, Tomás, is tidying up groups in the school's Claude Enterprise organization. Some of them were created by the university's identity provider, and the directory is still connected. He plans to loop over every unused group and remove it by API.

That plan works only for part of his list. The Claude API's Delete RBAC Group endpoint, `DELETE /v1/organizations/rbac_groups/{rbac_group_id}`, has an exception: an RBAC Group provisioned by an identity provider, which has the source type `"scim"`, cannot be deleted via the API as long as a directory is connected.

Tomás therefore splits the list in two. The `"scim"` groups are left out of the loop, and the script sends delete requests only for the others. The RBAC Groups API itself is offered only to Claude Enterprise organizations, which covers his case.